**Q: Which SDK languages work for Claude in Microsoft Foundry?**

Anthropic names three: Python, TypeScript and C#. Its Claude in Microsoft Foundry page says that developers can deploy Claude "with Python, TypeScript, and C# SDKs and more," so those three software development kits (SDKs) are not presented as the complete set of options. The page places this under the heading "Familiar workflows." The point is that developers deploy Claude through the Azure tools and workflows they already use, together with the Azure authentication, billing and governance already in place.